The `ant` CLI's two worker commands, `ant beta:worker poll` and `ant beta:worker run`, divide the job of serving a self-hosted environment in Claude Managed Agents (beta). `poll` claims work items from the environment's queue and runs each session in process. Adding `--on-work` makes it call your script for each work item instead. `run` handles one claimed session and then exits, which makes it the entrypoint for a per-session sandbox.

```bash
# Claim work items and run sessions in process
ant beta:worker poll

# Handle one claimed session, then exit
ant beta:worker run
```